### Is one last eval pass enough?

*Short on time. Can I close my Claude cost-reduction search with one run on the cases I tuned on?*

One pass is too little, since a single eval run can swing several points on sampling alone. The closing step re-samples the effort setting around your chosen point at n>=3, and it uses held-out cases (ones that played no part in tuning) if you have any. Timing matters as well. The re-sample comes after the prompt hillclimb, meaning the iterative prompt tuning on a fixed model. It also waits for the single retest of a cheaper model × effort cell: if that retest promoted the cheaper cell, that cell is the point you re-sample around.